Someone at a Claude Platform vendor has to be able to accept the Platform Zero Data Retention terms, so the vendor should identify an admin who can do that in the Verification Portal before its customers start applying to Anthropic for zero data retention (ZDR). A second requirement falls on whichever organization serves those end customers. The account team is the contact if it's missing, and it is called a Legacy ZDR arrangement.